Workspaces on Claude Platform on AWS can use your bucket for Enterprise Frontier Safeguards, currently in beta, only after **Test setup** passes, and running that test takes `ActivateAccountExternalStorage`. Connecting the destination beforehand takes `RegisterAccountExternalStorage`. Listing destinations needs `ListAccountExternalStorages`; viewing one needs `GetAccountExternalStorage`. Changing the display name calls for `UpdateAccountExternalStorage`, and deleting a destination, which spares the S3 bucket, calls for `DeregisterAccountExternalStorage`. In an IAM policy you write yourself, these are `aws-external-anthropic` actions allowed on `Resource: "*"`.